**Q: There are two zip downloads for the MCP chatbot lesson on Claude Academy. Which one do I start from?**

Start from `cli_project.zip`. In the Claude Academy course "Claude with Google Cloud's Vertex AI", it is the starter project for the MCP (Model Context Protocol) chatbot, and it's the code you build on through the rest of the MCP project. Download it, extract it to your preferred development directory, and open your code editor in the project folder. Inside is a `README.md` file with detailed setup instructions. The second download, `cli_project_COMPLETE.zip`, is the finished version of the chatbot, and it is meant for checking your work.